`updated_at` on a chat in the Claude Compliance API List chats response (`GET /v1/compliance/apps/chats`) is the last update timestamp, in date-time format. Three events change it: the chat receives a new message, the chat is moved into or out of a project, or the chat is deleted in claude.ai. Other edits carry no such guarantee, and renaming the chat is one example that may leave the value as it was.